**Writing exercise: turn a Claude API error into a status update**

An on-call engineer in Tokyo must tell teammates why a Claude-backed feature is down. The Messages API returned HTTP 429 with this error object:

```json
{
  "type": "rate_limit_error",
  "message": "You have reached your API usage limits: your organization has crossed its monthly API usage threshold, set based on your organization's API tier. You will regain access on 2026-09-01 at 00:00 UTC.",
  "details": { "error_code": "enforced_spend_limit_reached" }
}
```

*First draft:* "We are sending too many requests and should recover in a minute."

The draft trusts the error type too much. The Claude API uses `rate_limit_error` both for an exceeded rate limit and for a reached monthly spend cap, the ceiling on what an organization may spend per calendar month. Here `error.details.error_code` is `enforced_spend_limit_reached`, which marks the spend cap on the Messages API, and such a response arrives without a `retry-after` header. The message agrees: it names the monthly threshold tied to the API tier and finishes with the time that access returns.

*Second draft:* "We reached our Scale tier cap of $200,000 USD for August. Unless our limit is raised first, access returns on 1 September at 00:00 UTC, which is 09:00 in Tokyo."

This version gives the cause, the amount and the time. A manager will probably ask whether any tier allows more. Scale has the largest cap among the Start, Build and Scale tiers. The Custom tier has no monthly spend cap, and an organization on it arranges its limits with its account team.